An audit of a data-analysis agent on the Claude API with Claude Opus 5.5 turns up three habits that discard reasoning: a re-rendered system prompt, a tool list that grows when a plugin connects, and charts dropped by a size cap. The developer is tempted to patch everything in one commit.

All three break preserved thinking, which requires replayed `thinking` blocks to match the conversation that produced them. The better plan ranks the causes by reasoning lost, meaning the turns of reasoning that each one costs, and fixes them with one diff per cause. Around each diff, the developer replays the test conversations and compares two figures before and after: the share of conversations with a break, and the turn where the first break occurs. Separate diffs show what each fix achieved, so each can be kept or reverted on evidence.